# The Feedback Loop in AI-Native Development with Claude

Claude Academy's AI-native SDLC (software development lifecycle) playbook gives a standing rule for coding sessions: always give Claude a way to verify its own work. The check can be tests, a build, or a screenshot diff. This arrangement is called the feedback loop, and it lets a session find and fix its own mistakes before an engineer sees them. Setting it up is the job of the engineer who runs the session.

The loop exists because of timing. In a traditional process, the signal that code works arrives late: CI reports minutes later, a tester days later, and production weeks later. Once an agent is producing the code, a late signal means that a person has to check all of its output, and that person becomes the bottleneck. With a loop in place, Claude runs the tests, runs the build or takes the screenshot, and iterates until the check passes. The work that reaches the engineer has already passed it.

A verifier subagent, covered in the playbook's Stage 3: Build, is a different thing. The feedback loop runs through the whole task, as many times as the work requires. The verifier subagent is one way to package the final check. It runs in a fresh context window once the session believes the work is done, so its verdict is not colored by the assumptions that produced the code.

Three numbers show whether the loop works. The leading indicator is the first-pass CI success rate for agent-written changes, which the CI system already supports. The lagging indicators are review time per pull request (PR), taken from PR metadata, and the change failure rate from an incident tracker. Review time should fall once the tests catch what reviewers used to catch.